**Research and a first draft for one reader**

Dev, a policy analyst, is reading up on a topic and sketching a memo. The draft is rough and only useful to him for now. His company has Claude in its Slack channels, and he wonders whether to post the task there.

Cowork suits this better. Among Anthropic's ways of working with Claude on real tasks, Cowork runs in claude.ai chat, uses the person's own access through personal OAuth connectors, and shows the work to that person alone. It is best for personal research and drafting.

The other two serve different needs. Claude Tag works in Slack channels with service-account credentials an admin sets, and the whole channel sees the output. Claude Code works in a terminal or IDE for hands-on coding. Dev opens Cowork in claude.ai, where his own connectors supply what he needs.